**Test app for connector sign-up**

The test app is a separate OAuth app in the Claude Console, made for the test server used in sign-up with Claude from a connector (beta). The test server is a copy of the connector and its authorization server that the listing doesn't use. The test app has the same client type as the main app and is set up the same way, with the test server's redirect URI. The server gets the test app's client ID. Publishing the test app isn't necessary.